# How to format every file that Claude Code edits with Prettier

This procedure uses a hook, a shell command that Claude Code runs at a set point in its lifecycle, so that formatting does not depend on Claude choosing to run the formatter.

**1. Install `jq`.** The hook command uses it to parse JSON. Run `brew install jq` on macOS or `apt-get install jq` on Debian and Ubuntu.

**2. Add the hook.** Put this block in `.claude/settings.json` in the project root:

```json
{
  "hooks": {
    "PostToolUse": [
      {
        "matcher": "Edit|Write",
        "hooks": [
          {
            "type": "command",
            "command": "f=$(jq -r '.tool_input.file_path') && npx prettier --write --ignore-unknown \"$f\""
          }
        ]
      }
    ]
  }
}
```

The event is `PostToolUse`, and the `Edit|Write` matcher restricts it to the file-editing tools. The command reads the edited file's path from `.tool_input.file_path` and hands that path to Prettier.

**3. Test it.** Ask Claude to add a line with single-quoted strings to a JavaScript file, then open the file. Under Prettier's default settings the strings now have double quotes. Expect no confirmation in the conversation, because Claude Code shows nothing there when this hook succeeds. The reformatted file is the evidence that it ran.

**4. Decide whether `Edit` and `Write` are enough.** A file that a `Bash` command rewrites has not gone through either tool, so this hook does not run for it. When a specific file must be reformatted however it changes, use a `FileChanged` hook instead.